`precondition` and `expected_content_sha256` are two separate content-hash parameters for memories, the text documents in a Claude Managed Agents (beta) memory store, and they belong to different operations:

| Operation | Content-hash parameter |
| --- | --- |
| CreateMemory | Accepts no `precondition` |
| UpdateMemory | Optional `precondition` object |
| DeleteMemory | Optional `expected_content_sha256` |

The object that UpdateMemory takes has the form `{"type": "content_sha256", "content_sha256": ...}`, and no other memory operation accepts it.